**Setup passed with a new token, and three setup tokens are left**

Say it took three setup tokens to get setup through on a Claude Enterprise MCP tunnel install. After the interrupted install or procedure is completed, an Owner or Primary Owner revokes all that remain unrevoked, and on Helm the `tunnel-setup` Secret is deleted if present. The certificate authority (CA) check waits for the new certificate to be served when setup added a CA or a new certificate is coming; otherwise it happens right away. This step is named "Revoke the token" (research preview: release 3.0.0 onward).